Deploying the Express app that caches Zoom Server-to-Server OAuth tokens in Redis as a container takes six Dockerfile instructions. `FROM node:18` picks the base image and `WORKDIR /app` sets the directory. `COPY package*.json ./` followed by `RUN npm install` installs dependencies before `COPY . .` brings in the rest of the code. `CMD ["node", "index.js"]` launches the app. This Dockerfile belongs to "S2S OAuth with Redis Caching (Production Pattern)" in the partner-built Zoom plugin of anthropics/knowledge-work-plugins.